**Q: How old is FreshTrak's code, and how is it being updated?**

The codebase of FreshTrak, Mid-Ohio Food Collective's platform for pantries and food banks, goes back more than 15 years. The team uses Claude Code to refactor it. Mark Mollenkopf, Director of Software Engineering, described the effort in Anthropic's case study: "We've been using Claude Code to help us refactor our legacy code base. That goes back fifteen-plus years, and we're now modernizing it with new levels of access, security, and an enhanced user interface." Modernization makes up much of the deeper work that the Food Collective's engineers do in Claude Code, which includes larger refactors, migrations and multi-service changes.